**A vendor has us authenticate with a private key using the OAuth 2.0 JWT bearer flow. I've heard OAuth credentials are read-only in the Claude Tag API. Am I stuck?**

No. OAuth sign-ins are read-only in the Claude Tag API (beta, Claude Enterprise plan), but the JWT bearer flow has its own type that the API can create. Set `auth.type` to `oauth2_jwt_bearer`, which holds a private key for that flow. Beside the type in `auth`, send `private_key`, `token_endpoint`, `issuer` and `audience`. Three more fields are optional: `subject`, `scope` and `jwt_lifetime_seconds`. The `private_key` value goes in as a JSON string. Give the key only the access that Claude needs, since anyone working with Claude where the bundle applies can have Claude use it.